**Getting tools to Claude and running them on an MCP server**

Claude needs to be sent a list of the tools it may use, and a tool that Claude asks for has to be executed on the MCP server that provides it. Both jobs pass through one component, the MCP client. The Python project in the Claude Academy course "Claude with Amazon Bedrock" gives its client one function for each job: `list_tools` fetches the available tools and `call_tool` executes a requested one.